**Q: Where does plugin management live in the Claude platform API, and what does it cover?**

The beta organization Plugins API on the Claude platform sits under the path `/v1/organizations/plugins`. At the top level it has five operations on Plugins themselves: create, get, update, list and delete. Beneath an individual Plugin there are three more groups of endpoints. One handles versions, one handles installation settings (which say which members an organization-owned Plugin is for), and one lists the shares that the owner of a member-owned Plugin has given.

```
/v1/organizations/plugins
/v1/organizations/plugins/{plugin_id}
/v1/organizations/plugins/{plugin_id}/versions
/v1/organizations/plugins/{plugin_id}/installation_settings
/v1/organizations/plugins/{plugin_id}/shares
```